# Cost Evidence in the quote-build Skill When Systems Are Missing

The quote-build skill belongs to Claude for Manufacturing, a plugin in Anthropic's `claude-plugins-official` repository that is published as a reference implementation and is not actively maintained. The skill prices make-to-order jobs and traces every number to its origin. It needs no connector: the intake form and pasted cost figures are enough, and each absent data source has its own defined fallback.

Three fallbacks concern cost evidence, and the broadest applies when the plant's ERP system (NetSuite or Infor M3) is unavailable. Standard cost, actual cost and purchase-price history all disappear together. The skill instructs Claude to ask directly for material prices and rates and to label the entire buildup as supplied rather than sourced.

A narrower gap is the absence of cost from closed work orders. The buildup then rests on standard cost and carries the label "standard cost (3rd preference, no actual-cost comparable)". The label is needed because a standard cost does not reveal whether the last job made money.

The third gap is purchase-order history. Material is normally priced at the amount actually paid on a named purchase order. Without that history, the price comes from a current supplier quote or a supplied figure, and its date is stated.

A missing ERP also reaches beyond this skill. Within Chain 1, the plugin's RFQ-to-quote sequence, two things rely on cost history: the quote-build step and the bid/no-bid decision made at intake. With no ERP connected, both fall back to document-based comparables, and the chain is required to say so instead of quietly delivering weaker output.